The **Policy for new workspaces** is an optional part of setting up Enterprise Frontier Safeguards (EFS), a beta feature, on Claude Platform. It is the fourth of five setup parts, after getting access, adding cloud resources and turning on EFS for a workspace, and before checking the setup. The policy covers the whole organization. With it, you select the settings for new workspaces so that they use EFS controls.